**Reset to default** removes your own level's value for a setting on the Claude for Government Config page, so the setting returns to whatever the level above provides. To use it, expand the setting, select **Reset to default**, and save. It clears only your value. Values set at other levels of the chain, such as the tenant, a directory group or an organization, are unaffected and remain in effect.